Claude Platform, Claude Platform on AWS, and Claude Models on Google Cloud (Anthropic managed) share one rule for customer-managed encryption keys (CMEK). Attaching a key there turns on Access Transparency, the record of Anthropic personnel accessing content, solely for the workspace the key is attached to. An earlier case is checked first and overrides this rule: an organization that offers Enterprise Frontier Safeguards to its customers follows that case instead.